When code passes an end customer's ID through an SDK's user profile argument, the SDK places the value in a request header. This holds on Claude Platform on AWS and equally on Claude Models on Google Cloud (Anthropic managed), where the header is the place a request carries the ID that attributes it to that customer. For a profile with the ID `uprof_011CZkZCu8hGbp5mYRQgUmz9`, that string becomes the header's value. The header's name is `anthropic-user-profile-id`.